**Hi all, I'm putting together a little Python ticket sorter and want to copy a known-good request instead of guessing. Which model and parameters does Anthropic's routing example send?**

It uses Claude Haiku 5.5 at low effort, with `max_tokens` of 2048 and streaming off:

```python
import anthropic

client = anthropic.Anthropic()
DEFAULT_MODEL = "claude-haiku-5-5"

message = client.messages.create(
    model=DEFAULT_MODEL,
    max_tokens=2048,
    output_config={"effort": "low"},
    messages=[{"role": "user", "content": classification_prompt}],
    stream=False,
)
```

Here `classification_prompt` is a string that holds the instructions, the valid intent labels, a few examples, and the ticket text, all sent as one user message. In the example, the client and `DEFAULT_MODEL` are defined once at the top of the script, and the `create` call sits inside the classification function.